**Pilot plan: trying CMEK on Claude Enterprise without committing the main organization**

An IT lead wants to see how customer-managed encryption keys (CMEK) affect daily work before adopting an AWS KMS key company-wide. Claude Enterprise gives the key an organization-wide scope and permits only one key. Adding it turns off or changes some features for every user and can't be undone. The pilot therefore runs in a separate organization.

**Who does it.** An Owner or Primary Owner of the pilot organization, which needs CMEK turned on, the Compliance API on, and Anthropic's approval for Access Transparency.

**Procedure in claude.ai**

1. Under **Organization settings**, open **Data and privacy** (https://claude.ai/admin-settings/data-privacy-controls) and locate **Encryption keys**.
2. Click **Add key**, give the key a **Display name** and select **AWS KMS**.
3. Select the checkbox confirming that you have read the CMEK documentation, then click **Continue**.
4. Confirm that the key policy holds the organization ID shown in the dialog box, and that you are in the pilot organization.
5. Paste the key's ARN into **KMS key ARN** and click **Add**. The pilot organization can't remove or replace the key afterward.

**Reading the outcome.** Allow up to 30 seconds for the check.

| Message | Action |
|---|---|
| **Encryption key configured.** | Click **Done**. |
| **The encryption key couldn't be added.** | Find the cause and retry. |

**During the pilot.** Testers note which of their tasks are touched by the changed features. The pilot key stays in AWS KMS for as long as the pilot's data matters, since Anthropic can't recover protected data after a key is deleted.